`MessageCountTokensParams::from(&params)` converts existing message params into the form needed for token counting in the beta Anthropic Rust SDK for the Claude API. The `params` value is the `MessageCreateParams` that you would otherwise pass to `client.messages().create`. Hand the converted value to `count_tokens` on the messages resource:

```rust
client.messages().count_tokens(MessageCountTokensParams::from(&params))
```

The conversion takes a reference to `params`.